To see which Slack channels are set up for Claude Tag in a single Slack workspace, an organization sends a GET request to a beta endpoint of the Claude API. The answer arrives newest first, ordered by each channel's `created_at` value, and it contains set-up channels only. That operation is called List Slack Channels, and its path is:

```
GET /v1/organizations/claude_tag/slack_channels
```